**Who decides the pinned organization when a host launches Claude Code**

An app that starts Claude Code can pin the Anthropic organization through parent settings, and the five `allowManaged*Only` locks don't prevent that. What overrides it is an org UUID in the managed settings that Claude Code applies: that UUID is enforced and the host's is rejected. Without one, the host's value stands. The key involved, which Claude apps gateway sign-in never checks, is `forceLoginOrgUUID`.